**Why Team and Enterprise users may not see `/web-setup`**

On a Team or Enterprise plan, the Claude Code CLI hides `/web-setup` by default, so connecting GitHub to cloud sessions from the terminal isn't possible at first. Making the GitHub connection in the browser is the route to take in the meantime. The command is available on these plans only after an Owner switches on a setting that starts out off, the toggle named Quick setup.